**The agent from my Claude Code plugin has `permissionMode` set in its frontmatter, but nothing changes. Is that a bug?**

That behavior is intentional. For security reasons, a subagent loaded from a plugin doesn't support three frontmatter fields: `hooks`, `mcpServers`, and `permissionMode`. Claude Code ignores them when it loads agents from a plugin, so the value you see in the file has no effect.

If you need any of those fields, take the agent out of the plugin. Copy its Markdown file into `.claude/agents/` to make it a subagent of the current project, or into `~/.claude/agents/` to have it in all your projects. The restriction concerns only agents that are loaded from a plugin.